**Highlighting the loudest speaker in a Zoom Video SDK web app**

Finding the loudest speaker in a Zoom Video SDK for Web session needs no sorting by the app, because the speakers arrive already ordered by volume and index 0 is the loudest. The Zoom plugin's example checks that the array has at least one entry before reading `payload[0].userId` and marking that user in the interface. This ordered array is the payload of the `active-speaker` event.

```javascript
client.on('active-speaker', (payload) => {
  if (payload.length > 0) {
    highlightActiveSpeaker(payload[0].userId);
  }
});
```